**`billing_error` (402) in the Claude API**

`billing_error` is returned with HTTP 402 and means that the Claude API found an issue with your billing or payment information. The remedy starts with reviewing your payment details. The place to check them is the Claude Console at https://platform.claude.com, unless you use Claude Platform on AWS, in which case the place is AWS Marketplace.